A developer building a language-tutoring app remembers experimenting with a raw text-completion model that ignored her requests and simply continued whatever she typed. She wonders whether Claude needs the same elaborate tricks before it will follow an instruction or hold a conversation with a student.

Claude is not in that raw state, because it has been trained with reinforcement learning from human feedback (RLHF) to be a more helpful assistant. RLHF takes a pretrained language model, meaning one that has only learned to predict the next word from a large body of text, and trains it to act in line with what people prefer. That can include getting better at following instructions or behaving more like a chatbot. For the tutoring app, the model reached through the Claude API has already been through this training, unlike the completion model she tried.